A craft brewery logs fermentation readings through an agent that types them into an aging desktop program. The agent runs on Claude Sonnet 4.6 with the beta `computer_20251124` version of Claude's computer use tool, which gives Claude screenshots plus mouse and keyboard control. The developer wants to try Claude Opus 5.6 next quarter and asks when the rewrite has to happen.

It has to happen before the model switch, and no earlier. Integrations on `computer_20251124` or `computer_20250124` continue to run untouched on the models listed for their version. Claude Opus 5.6 accepts the `computer_toolset_20260801` toolset but not the brewery's version, so that move is what forces the upgrade. Either older version follows the same list of ten changes, which cover headers, the `tools` entry, the agent loop and screenshot sizing. They are meant to be applied together, not released one at a time.